The lead of a team maintaining a large, long-lived application has seen assistants do well on toy examples and stumble on her real system. She asks what a tool needs before it can help with live software.

Anshul Ramachandran of Windsurf gave this answer in Anthropic's case study: "Success with AI in production environments starts with understanding complex codebases. Without that foundation, even the best AI models will fall short."

Windsurf built that foundation from its background in ML (machine learning) infrastructure and years of work with large enterprises, developing systems for parsing and understanding complex codebases. The case study says these capabilities complement Claude's strengths and enhance its effectiveness. It also says that Cascade, Windsurf's Claude-powered coding agent, can understand and work with production code, unlike typical AI assistants that struggle with complex applications.